Tool search is enabled in Java by adding one more tool to a Claude API request sent with the non-beta `client.messages()`. The tool's type is set explicitly to the constant `TOOL_SEARCH_TOOL_REGEX_20251119`, as in this Java SDK call:

```java
.addTool(ToolSearchToolRegex20251119.builder().type(ToolSearchToolRegex20251119.Type.TOOL_SEARCH_TOOL_REGEX_20251119).build())
```

The class to import is `com.anthropic.models.messages.ToolSearchToolRegex20251119`.